Grace is a novelist on Claude Max who chats with Claude for hours and often reaches her usage limit. She read that her plan includes $100 a month for something and hopes that claiming it will give her longer conversations.

That amount is the monthly API credit for the Claude Platform, and it is separate from her plan limits. The credits that come with Max, Ultra, and Team plans don't change usage limits in Claude, Claude Code, or Claude Cowork. After she claims them, her limit in the Claude app stays where it was, and the credits don't pay for extra usage there either.

They would help if Grace built something of her own, such as a script that sends chapters to the Claude API for continuity notes, or if she tried prompts in the Playground in the Claude Console.